**Mutect2 gave me zero variants in nf-core/sarek. I marked my tumor as 0 and my normal as 1 in the samplesheet, which I thought was the convention. Did I get that wrong?**

You have the codes reversed. In an nf-core/sarek samplesheet, the added `status` column uses 0 for normal and 1 for tumor. The sarek 3.7.1 reference in Anthropic's Bio-Research plugin shows it this way:

```csv
patient,sample,lane,fastq_1,fastq_2,status
patient1,tumor,L001,tumor_R1.fq.gz,tumor_R2.fq.gz,1
patient1,normal,L001,normal_R1.fq.gz,normal_R2.fq.gz,0
```

The same reference covers your symptom in its troubleshooting advice: when Mutect2, the GATK somatic caller, returns no variants, verify the tumor/normal pairing in the samplesheet by checking the `status` column.